**Giving reports a defined shape in an Agent Skill**

Reports produced through an Agent Skill on Claude Platform can be given a defined structure by placing an outline in the Skill's instructions:

```markdown
# [Analysis Title]

## Executive summary

## Key findings

## Recommendations
```

The bracketed title is a placeholder to fill in. How binding the outline is depends on the author's needs; it may be presented as mandatory or as a default that Claude adjusts. Supplying an output format in this way, with strictness chosen to suit the task, is known as the template pattern.